**How to check a draft postmortem against the "Ship Your First Managed Agent" conventions**

The fictional on-call team in Anthropic's "Ship Your First Managed Agent" workshop sample keeps its postmortem rules in `memory-seed/postmortem-conventions.md`, in the anthropics/cwc-workshops repository. A postmortem is the report written after an incident. The four checks below cover how a draft is scoped, timed, followed up and connected to past incidents.

1. **Count root causes, not alerts.** A page is an alert sent to the on-call engineer, and several pages can come from one underlying fault. The convention reads: "One incident per root cause." Where two pages trace back to the same cause, the draft should contain a single incident for them, with the second page recorded as a symptom.

2. **Read every timestamp.** The file says: "Times are UTC, written HH:MM:SS." A time given in a local zone needs converting to UTC, and a time that shows only hours and minutes needs its seconds.

3. **Go through the action items one by one.** An action item is a piece of follow-up work that the postmortem lists. Confirm that each names the team that owns it and states its priority, since the rule applies to every item in the list.

4. **Look back at earlier postmortems.** Ask whether any follow-up from a previous write-up would have prevented the incident now being described. If one would have, the draft has two obligations: it says so, and it links the earlier incident. This rule is conditional, so it applies only when such a follow-up exists.